**Q: Which query parameter on the Claude Enterprise Spend Limits API returns only members above 80% of their cap? I can't find it.**

No such parameter exists; the server doesn't filter on that ratio. You calculate it in your own code. Fetch rows from `GET /v1/organizations/spend_limits/effective`, and for every member with a positive cap divide `period_to_date_spend` by `amount`. Flag the member when the result meets or passes your threshold. Eighty percent is one reasonable choice, and you can pick another.

As an illustration, a member with an `amount` of `"75000"` and a `period_to_date_spend` of `"60000"` is at 0.8 and would be flagged. Both values are decimal strings in minor units, so convert them to numbers first. A `"0"` cap counts as already at-limit.